Time configuration is group 4 of the onboarding interview in Anthropic's Claude for Manufacturing plugin, and its details are kept in a separate file, `time-config.md`. The group covers the time zone of each data source, the shift pattern, the production-day boundary, cross-midnight attribution and the definition of planned production time. It ends with an offset self-check.